**Reference: admin credentials for OpenTelemetry destinations on each Claude platform**

The Claude API can emit an OpenTelemetry span for every model request and tool use that it runs. It delivers those spans to a *destination*, a record of your observability platform's OTLP endpoint and how to authenticate with it. Destinations can be added through the Admin API, and the credentials for doing so depend on the platform.

| Platform | Credentials | Notes |
| --- | --- | --- |
| Claude API | An `ant` CLI sign-in as an admin, or an `org:admin` token for a service account with the admin role | A Console Admin API key is always refused for changes to destinations. Other API keys are refused by default. |
| Claude Platform on AWS | AWS credentials that sign each request | Requests go to `https://aws-external-anthropic.{region}.api.aws`. The IAM policy decides who can manage destinations. |
| Claude Models on Google Cloud (Anthropic managed) | Google Cloud credentials, with the SDK, the CLI, or HTTP requests | HTTP requests, such as cURL, use the base URL for organization-level routes, ending in `/claudeOrganization/invoke`. |

Three details qualify the table.

On AWS, a request is limited in the workspaces it can name: only those of your AWS account in the Region that receives the request.

On Google Cloud, CLI users skip `ant auth login` and clear CLI credentials such as `--profile` and `ANTHROPIC_API_KEY`.

A CLI sign-in that uses `--profile` has a side effect, because that profile becomes the active profile. From then on, SDK clients and `ant` commands that name no profile use it, unless `ANTHROPIC_API_KEY` is set. The sign-in prints the name of the profile that was active before, and running `ant profile activate` with that name restores it.